**Deliverables in the "Create brand assets" example**

Claude Academy's "Create brand assets" example shows Claude delivering three files for the Morning Ritual coffee shop. `morning_ritual_business_card.pdf` is a print-ready 3.5" × 2" business card with 1/8" bleeds and crop marks. `morning_ritual_qr.png` is a high-resolution QR code. `morning_ritual_poster.pdf` is a print-ready 18" × 24" flyer in CMYK color at 300 DPI.